A live event stream shows only what happens after it opens, so a C# client that reconnects to a Claude Managed Agents session (beta) needs another way to see earlier events. History items expose the same `.Value` types as streamed ones, which means the same type patterns, for example `case BetaManagedAgentsAgentCustomToolUseEvent call`, match both. The call that fetches those past events is `List` on `client.Beta.Sessions.Events`, followed by `Paginate()`:

```csharp
var past = (await client.Beta.Sessions.Events.List(session.ID)).Paginate();
```